"Blocking the Message Loop" is a mistake described in the Zoom plugin's Windows Video SDK guide. A Zoom Video SDK callback that sleeps or spins stops the message loop, and no further Windows messages get processed. The guide's fix is to keep callbacks fast and to use async or threading for long operations. Either statement below causes the problem:

```cpp
// WRONG - blocking call prevents message processing
void onSessionJoin() override {
    std::this_thread::sleep_for(std::chrono::seconds(10));

    // Or this:
    while (waiting) { }
}
```